**Q: A colleague told me the Brand Voice plugin runs everything through one agent. Is that how it's set up?**

No. The Brand Voice plugin in the Claude marketplace includes five agents: content-generation, conversation-analysis, discover-brand, document-analysis and quality-assurance. They divide the work among them. The discover-brand agent searches enterprise platforms for brand materials, conversation-analysis works on sales call transcripts, and document-analysis works on brand documents. The content-generation agent produces brand-aligned sales and marketing content, and quality-assurance validates content and guidelines against brand standards.